Marta has just joined a small logistics company, and the IT lead has handed her an access key ID and a secret access key for AWS. She wants Claude Code to run through Amazon Bedrock without pasting those values into every new terminal window.

The AWS CLI can store them for her. She runs:

```bash
aws configure
```

At the prompts she enters the access key ID, the secret access key and a default region. The CLI writes the key to the `default` profile in `~/.aws/credentials`. Claude Code uses the default AWS SDK credential chain, and that chain reads the key from this file.

AWS warns against using an IAM user's access keys when developing purpose-built software or working with real data. If Marta's work fits that description, an SSO profile or `aws login` would give her temporary credentials.